**Get IP Allowlist credentials in Claude Enterprise**

`GET /v1/organizations/ip_allowlist`, the beta Claude API endpoint that returns an organization's IP allowlist, accepts one kind of credential from a Claude Enterprise organization: an organization-level Admin API key. That key must hold one of three scopes, `read:ip_allowlist`, `write:ip_allowlist` or `read:org_audit`, and any one of them is enough to read the list. The request also needs the header `anthropic-beta: admin-ip-allowlist-2026-10-22`. Claude Console organizations follow a different set of credential rules for the same endpoint.